The Local Falcon MCP server, a Claude marketplace plugin that tracks how businesses appear in AI search results and on map platforms, follows visibility trends over time. Its trend tools are `listLocalFalconTrendReports` and `getLocalFalconTrendReport`. Competitor research is another of its capabilities, with the stated aim of identifying strategic opportunities.